A product manager follows an older example for saving retrospective notes as a document in Zoom. The example sends the request to the main `zoom-mcp` server, and she cannot find a document tool among that server's four tools.

In the Zoom plugin from the anthropics/knowledge-work-plugins repository, Zoom Docs now have their own MCP server, `zoom-docs-mcp`. The plugin's tool reference warns against relying on older examples that route Docs creation through `zoom-mcp`. The dedicated Docs server exposes two documented tools: `create_file_with_content`, which builds a Zoom Docs document from Markdown, and `get_file_content`, which returns one as Markdown. In some MCP clients the first appears as `zoom-docs-mcp:create_file_with_content`. The plugin's README has a separate token variable for this server, `ZOOM_DOCS_MCP_ACCESS_TOKEN`.